Hana's logging script prints each fragment of a streamed reply by reading a field called `text`. It fails with a missing-key error whenever a fragment holds something other than prose.

Fragments in the beta Claude Messages API arrive as `content_block_delta` events, and the `delta` inside comes in six forms with different fields:

- `text_delta` has `text`.
- `input_json_delta` has `partial_json`.
- `citations_delta` has `citation`.
- `thinking_delta` has `thinking` and `estimated_tokens`.
- A signature delta (`BetaSignatureDelta`) is a form of its own.
- `compaction_delta` has `content` and `encrypted_content`, each a string or null.

Her Python script should look at the delta's type first and then read the matching field:

```python
delta = event["delta"]
if delta["type"] == "text_delta":
    print(delta["text"], end="")
elif delta["type"] == "input_json_delta":
    print(delta["partial_json"], end="")
```